A music festival's crew app reads a Slack channel's Claude settings when a stage manager opens the edit screen and writes them when she presses save, sometimes minutes later. The developer counts on a conflict status to warn her if a colleague saved in between.

The Claude Tag API, in beta for Claude Enterprise organizations, doesn't use `409` that way. A change that finishes between your read and your write produces no `409`. The status, when it has no error code, means that something else changed or removed the resource while the request itself was running.

When the app does receive one, it first checks `error.details.error_code` and looks up any code it finds. With no code, it reads the resource again, decides whether the change is still needed, and resends it if so.